**My build stages files in a subfolder of `%LOCALAPPDATA%\Temp`. I think I can still open that subfolder to a sandboxed session in srt on Windows. True?**

True. The Windows (alpha) profile read grant of Anthropic Sandbox Runtime (srt) makes nothing in `%LOCALAPPDATA%\Temp` readable, since every program you run drops files there, but the directory is not denied. Sessions stage their own directories in it, and the library does the same for its trust bundle. A session may therefore grant a directory inside it in the usual way, with `filesystem.allowRead` or `allowWrite`. What srt refuses is a grant of the temporary directory itself or of any directory above it, because such a grant would cover everything it contains.